`bump-plugin-shas`, the plugin SHA-refresh action in anthropics/claude-plugins-community, is called as a step after `actions/checkout@v4`. Its README says to always pin the action to a commit SHA and never to `@main`; `<PINNED-SHA>` below stands for that commit. The README's example workflow triggers on a cron schedule and on `workflow_dispatch`.

```yaml
on:
  schedule:
    - cron: '23 7 * * *'
  workflow_dispatch:

jobs:
  bump:
    runs-on: ubuntu-latest
    steps:
      - uses: actions/checkout@v4
      - uses: anthropics/claude-plugins-community/.github/actions/bump-plugin-shas@<PINNED-SHA>
```